A person weighing an opportunity that claims to offer Anthropic stock needs a way to tell whether the offering is legitimate before investing. Anthropic strongly encourages two steps at that stage. One is obtaining legal and financial advice from independent sources, since Anthropic's own warning on investment scams is general information and not advice of that kind. The other is verifying the offering through official regulatory databases.